**The config file points one way, the reviewer another**

A coding agent has read a configuration file that supports one fix, and the stronger model it consulted recommends a different one. Quietly dropping the finding is the wrong move: the reviewer did see it in the transcript but may have given it too little weight. One further consultation that states both positions and asks which constraint breaks the tie costs less than pursuing the wrong branch. The suggested advice-handling block for Claude's beta advisor tool (`advisor_20260301`) calls this a reconcile call.